A Model Context Protocol (MCP) server may offer more tools than an application wants Claude to use. A developer can name only the wanted tools (an allowlist), exclude the unwanted ones (a denylist), turn everything on, or give single tools their own settings. This Messages API toolset disables one tool and leaves the rest at the default of enabled:

```json
{
  "type": "mcp_toolset",
  "mcp_server_name": "example-mcp",
  "configs": {
    "specific_tool_name": {"enabled": false}
  }
}
```

All four options belong to the flexible tool configuration of Claude Platform's beta MCP connector.